Engineers who are skeptical about AI assistance often change their perspective after hands-on experience, Anthropic says, and a low-stakes event where the whole organization experiments together provides that experience. Such an event also brings out creative applications that an earlier pilot group may have missed, and it gives pilot users a place to pass on their techniques and prompts. For these reasons, "How to scale agentic coding across your engineering organization" suggests a hackathon in place of a phased rollout that leaves teams waiting for access.